**Operations note: what to log when `fallbacks="default"` is on**

A service that sends `model="claude-opus-5-6"` with `fallbacks="default"` to the Claude Messages API can no longer assume that `claude-opus-5-6` wrote every reply. This setting belongs to server-side fallback (beta `server-side-fallback-2026-07-01`), and it retries a refusal on whichever model Anthropic recommends for that refusal's category. The app never names that model, so its logs have to capture it from the response.

**Record the answering model.** When a fallback model answers, the top-level `model` field carries its ID. In Python that is `response.model`.

**Record tokens per attempt.** `usage.iterations` splits the call into entries. The requested model's try has type `message`, and the fallback's has type `fallback_message`, which looks like this, with `FALLBACK_MODEL_ID` standing for the real ID:

```json
{
  "type": "fallback_message",
  "model": "FALLBACK_MODEL_ID",
  "input_tokens": 412,
  "output_tokens": 264,
  "cache_read_input_tokens": 0,
  "cache_creation_input_tokens": 0
}
```

A `message` entry has the same fields. Storing them separately matters because each attempt is billed at its own model's prices and counts against its own model's rate limits.

**Expect runs on the fallback model.** After a fallback, a conversation's later requests can go straight to the fallback model for about 1 hour. This is sticky routing, and it avoids an attempt that would probably be declined. Several consecutive turns from a model other than `claude-opus-5-6` can therefore be normal.

**Keep counting refusals.** `"default"` has no effect on a category for which Anthropic recommends no model. Such a request stays refused.